MCP logging and progress notifications address the silence that surrounds slow tool calls in the Model Context Protocol (MCP). When Claude calls a tool that takes time to complete, such as one that researches a topic or processes data, users typically see nothing until the operation finishes. That wait is frustrating because a working tool and a stalled tool look the same. The notifications fill the gap with real-time feedback sent from the server during execution.